**Q: I'm new to building plugins for Claude Cowork. Does Anthropic's create-cowork-plugin skill come with sample plugins I can look at?**

It comes with three. The create-cowork-plugin skill belongs to the cowork-plugin-management plugin in Anthropic's knowledge-work-plugins GitHub repository, and its file `references/example-plugins.md` lays out three complete plugin structures at different complexity levels. They are meant as templates for the skill's Phase 4 implementation step.

- **Minimal:** `meeting-notes`, with a single skill and no other components.
- **Standard:** `code-quality`, with skills plus MCP, which handles integration with an external service.
- **Full-featured:** `engineering-workflow`, with skills, agents, hooks and MCP.

The file's full path in the repository is `cowork-plugin-management/skills/create-cowork-plugin/references/example-plugins.md`.